# Questions and Answers: When a Research Goal Is Too Broad

*These answers follow the Parameter Fixation Strategy skill in Anthropic's bio-research plugin, which helps scientists decide which project parameters to fix and which to let float, meaning stay open to change.*

**How can I tell that my project is under-constrained?**
The skill names four signs. The project statement is incredibly broad ("impactful work in..."), you feel paralyzed about where to start, you avoid committing because the options seem infinite, and you have no clear next experimental step.

**What does that look like in practice?**
The skill's example is "impactful cell engineering." Nothing specific is fixed, so the sheer number of options produces paralysis.

**How does the skill resolve that example?**
It fixes one meaningful constraint and offers three ways to do so. Option A fixes the CAR-T platform and then finds the best applications. Option B fixes autoimmune disease and then finds the best cell engineering approach. Option C fixes a specific rare disease and lets methods emerge.

**How will I know that I have landed in the right place?**
By the skill's description, a well-constrained project has one clear fixed parameter backed by a good rationale, with multiple paths available inside that constraint. You feel energized by the focused challenge, and if one approach fails, alternatives exist.

**What should I prepare before starting?**
Phase 1 opens with a request for four things: a description of your current project, your list of what seems fixed versus floating, the core expertise of your lab, and the aspect of the work that excites you most.